**If I have a CLAUDE.md at my repo root and another in the folder where I start Claude Code, the closer one overrides the outer one, right?**

No, there is no overriding. Claude Code concatenates every CLAUDE.md instruction file it discovers into context, so Claude sees the root file and the nearer file together. What location controls is the order: content runs from the highest directory down to your working directory, which means the instructions closest to where you launched Claude are read last.

Being read last doesn't cancel what came earlier. Both sets of instructions stay in context, and if two of them contradict each other, Claude may pick one arbitrarily. Remove the conflict from the files instead of counting on the inner one to win.